# Decision guide: npm or the native installer for Claude Code

Both routes deliver the same program. The `@anthropic-ai/claude-code` npm package installs the native binary that the standalone installer also provides. npm obtains it as a per-platform optional dependency (`@anthropic-ai/claude-code-darwin-arm64` is one example), a postinstall step links it, and the resulting `claude` executable never calls Node itself. The choice comes down to prerequisites and version handling.

**Which Node.js is on the machine?** The npm package requires Node.js 18 or later. An older version produces an `EBADENGINE` warning by default, and npm completes the install regardless. Where the requirement is met, the command is:

```bash
npm install -g @anthropic-ai/claude-code@latest
```

**Which npm is on the machine?** Run `npm --version`. A result beginning with `12` means the standard npm steps should be skipped in favor of the "Fix an npm 12 install" procedure in the Claude Code docs.

**What happens to old versions?** The native installer stores releases in `~/.local/share/claude/versions/` and cleans up by itself. These versions survive cleanup:

- the version the launcher points to
- any version in use by a session on the same machine
- the two newest versions

The installer can delete the rest. When that directory is on shared storage, a session on another machine may be running a version that gets removed, and that session loses its binary.

**Do you want to control cleanup?** Use a custom launcher. Claude Code then keeps every installed version and leaves deletion to you.